**Reliable tool inputs on a model that can't be forced to call the tool**

Claude Opus 5.6 and Claude Sonnet 5.6 reject forced tool calls on the Claude API, so with `tool_choice` at `auto` they might answer without using the tool. The shape of the calls they do complete can still be controlled. To have every completed call match the tool's `input_schema`, add one line to the tool definition. The feature is called strict tool use:

```json
{ "strict": true }
```